**`eventsListChanged` in `notifications/subscriptions/acknowledged`**

`notifications/subscriptions/acknowledged` shows a Model Context Protocol (MCP) client whether its request for event type change notices was accepted. In the Events extension (SEP-3415, Final, created 2026-10-05), a client sets `eventsListChanged` in the filter of `subscriptions/listen` to ask for `notifications/events/list_changed`. The server echoes `eventsListChanged` in the acknowledged filter if it agrees to honor the request. A server that never declared `listChanged: true` in its Events capability settings leaves the field out of that filter.